Growth in an application's traffic can bring it close to the per-minute or monthly caps that the Claude API enforces. Those caps are not permanent. Two things can raise them: the organization may advance over time from the level where it was automatically placed, and it may ask for more. The first is moving to a higher usage tier, and the second is requesting higher limits.